An engineering manager keeps rough notes on how long security scans of his team's services take. One scan halted in the afternoon and was picked up again the next morning in the same session, and its reported duration looks far longer than the others.

The Claude Security plugin for Claude Code accounts for this. When a scan is resumed with `/claude-security continue the scan`, the plugin's `continue-scan.md` recipe applies, and it requires every delivery message under that recipe to say that the duration includes any time the scan sat stopped. The delivery message itself follows the original scan's recipe, `scan-codebase.md` or `scan-changes.md`.

For the manager, the figure on a continued scan therefore covers the overnight pause as well as the time the scan was running.